Pointing Claude at something visible on a web page became possible with a marked-up picture in a Claude Desktop Code session on 2026-08-04. The user captures what is on display, draws attention to the relevant part with annotations, and attaches the image to the chat. This works on external sites too. Version 1.25927.0 introduced it as capture and annotation for the Browser pane.